Five model families on Claude Platform have newer members that can answer in JSON following a schema. Opus has `claude-opus-5`, `claude-opus-5-5` and `claude-opus-5-6`; Sonnet has `claude-sonnet-5`, `claude-sonnet-5-5` and `claude-sonnet-5-6`; Haiku has `claude-haiku-5-5`. Fable has `claude-fable-5`, `claude-fable-5-1` and `claude-fable-5-2`, and Mythos has `claude-mythos-5`, `claude-mythos-5-1`, `claude-mythos-5-2` and `claude-mythos-preview`. All of them support structured outputs, which has its own guidance for Claude 5.5 and earlier models.